When a server-sent events (SSE) client gets an event whose `data` is an empty string, the correct handling is to store the `id` for `Last-Event-ID` and skip the event handler callback. Such events are valid, because the SSE standard expressly allows empty `data`. The Model Context Protocol proposal SEP-1699, created on 2025-10-22, cites this behavior in support of the priming event it requires servers to send when a Streamable HTTP stream begins. For today's binding rules, consult the current MCP specification.